**`docker-compose.yaml`, `.env`, `config` and `data` as a starting point**

`docker-compose.yaml`, `.env`, and the `config` and `data` directories make up the documented Docker Compose layout for a Claude Enterprise MCP tunnel. Together they form a reference deployment, and you are responsible for adapting it to your organization's security requirements. The steps that write these files cover one host. When you want more hosts, finish the first one this way and bring up the rest with the procedure for adding a host.